The disk on a server behind a travel-booking assistant is filling up. The developer finds months of log files in which his own code recorded full conversations and tool results. He asks whether a setting on Anthropic's side can expire them.

Anthropic can't do that for him. The assistant uses Claude Managed Agents (beta) with a self-hosted sandbox, so conversation content and tool outputs pass through his worker, the process that serves sessions on his infrastructure, and stay in his environment. Once that content has been delivered, Anthropic has no visibility into what the worker does with it, and it falls outside Anthropic's data lifecycle controls.

Retaining, redacting, or deleting the data is his responsibility, under his own policies. In practice he decides what the worker writes to logs and how long the files are kept, then implements the removal on his own systems.